**Will a longer stall window fix a failed workflow agent?**

More time helps a Claude Code workflow agent only when its attempts ran out the stall window, the period Claude Code waits for output before ending an attempt. That case is reported as `agent stalled on all 6 attempts`. If instead every response stream fell silent and was cut off earlier by a streaming idle watchdog, extending the window changes nothing, since the watchdog's timeout comes from `CLAUDE_STREAM_IDLE_TIMEOUT_MS`. Claude Code reports that second case as `agent lost its reply on all 6 attempts`.